A freelance web developer named Tomás has been teaching himself to build with Claude in the evenings. He has no way to check what he has retained, so he writes his own flashcards, and he would like something that marks the end of his study.

The Claude Academy course "Building with the Claude API", at academy.claude.com, has checkpoints built in. It contains 8 quizzes. Seven of them close a topic: accessing Claude with the API, prompt evaluation, prompt engineering techniques, tool use with Claude, features of Claude, Model Context Protocol, and agents and workflows. The eighth and last quiz is the Final Assessment. After it, the course outline lists a completion badge.

Tomás can take each quiz when he reaches it and then finish with the Final Assessment. Two sections, "RAG and Agentic Search" and "Anthropic apps - Claude Code and computer use", list no quiz of their own.